**Fixing key file ownership for the MCP Inspector under Compose**

On a Linux machine where the local uid is not `1000`, the MCP Inspector's encryption key file needs a new owner before Docker Compose passes it in. Loosening its `0600` mode is the wrong fix; hand the file to uid `1000` instead:

```bash
sudo chown 1000 ~/.config/mcp-inspector/secret-key
```

Ownership matters because host owner and mode carry over into the container unchanged. Outside Swarm, that is how Compose secrets work: they are bind mounts.